"Lay the foundation" is Step 1 of Anthropic's Enterprise AI Transformation Guide for Life Sciences. Its premise is that driving AI adoption across a life sciences organization starts with deliberate groundwork. The step covers three tasks: defining an AI strategy around life sciences use cases, building alignment among scientific, regulatory and technical stakeholders, and establishing governance that meets Good Practice (GxP), FDA and EU AI Act requirements.